**The Requests tab or page**

Requests is a tab of Plugins & skills, or a separate page in the Library group, in Claude Organization settings on Team and Enterprise plans. It lists the plugins and skills that members have asked to publish to the organization. Whoever manages the organization's plugins, such as an Owner, approves or denies each of them from here.